**I figured context management would be one more field for `client.Messages.New` in Go. Am I using the wrong params struct?**

Yes. Context editing and compaction are beta features of the Claude API, and the Anthropic Go SDK exposes them on the beta call. Use `client.Beta.Messages.New` with `anthropic.BetaMessageNewParams`, which has the `ContextManagement` field. Its type is `anthropic.BetaContextManagementConfigParam`, and its `Edits` field is a `[]anthropic.BetaContextManagementConfigEditUnionParam`. Each element is a union in which you set the edit you want:

```go
ContextManagement: anthropic.BetaContextManagementConfigParam{
    Edits: []anthropic.BetaContextManagementConfigEditUnionParam{
        {OfCompact20260112: &anthropic.BetaCompact20260112EditParam{}},
    },
},
```

Set the matching value in `Betas` too. The compaction edit shown here needs `compact-2026-01-12`, while the edits that clear tool uses or thinking need `context-management-2025-06-27`.